**If `query()` throws, do I lose the cost?**

*Experienced with the Claude Agent SDK, but unsure here: when a run fails with an exception, I assume no cost data ever reaches my loop.*

That holds for only some failures. A single-shot `query()` first yields an error result and then throws in TypeScript or raises in Python. Code in your loop that handles result messages has already run by then, and error results carry `total_cost_usd`, so save the value there and it remains available in your catch or except block. Connection failures and process failures are different: they yield no result message, so the failure itself gives you no cost figure. The final result of a session crash may also carry the field zeroed, so keep the last nonzero value.